Fermentation graphs from a craft brewery's tanks go to a cheap model that may ask a stronger one for help, and the logs show it asking on most graphs. On Claude Platform this is the advisor pattern: an executor model does the task and consults an advisor model. A consult that fires on most tasks costs more than running the stronger model itself.

Anthropic measured this on Chartography, a chart-reading benchmark, on Claude Managed Agents. On August 30, 2026, a low-effort Claude Opus 5 executor with a Claude Fable 5.1 advisor averaged 65.0. Claude Fable 5.1 alone at `medium` effort scored 67.5, equal within run-to-run noise, and the pairing cost about 1.8 times as much per task. The brewery's developer should count the share of tasks with a consult and, since it is most of them, price the stronger model alone on cost per completed task.